After a merger, Hana inherited plugin catalogs for Claude Code scattered across GitHub, a GitLab server, a web host and some local folders. She needs to know how to describe each one in the organization's list of permitted sources.

That list is the managed-only setting `strictKnownMarketplaces`, and it accepts eight source types: `github`, `git`, `url`, `file`, `directory`, `hostPattern`, `pathPattern`, and `skills-dir`. Most types match exactly. `hostPattern` and `pathPattern` match by regular expression instead. A `github` entry can use an owner wildcard, `"<owner>/*"`, to cover every repository under one GitHub owner, on Claude Code v2.1.223 or later.

This `managed-settings.json` mixes all three styles:

```json
{
  "strictKnownMarketplaces": [
    { "source": "url", "url": "https://plugins.example.com/marketplace.json" },
    { "source": "pathPattern", "pathPattern": "^/opt/approved/" },
    { "source": "github", "repo": "acme-corp/*" }
  ]
}
```